**Q: First time writing a Claude Code mod, and my edit produced a `reload failed` line. What do I do now, and how will I know when it's working?**

The line ends with a reason, and that reason names what to correct. It comes in two forms:

```
reload failed, the previous version stays loaded: <reason>
reload failed: <reason>
```

For both, fix the problem the reason describes and save your change. Then watch for a `reloaded` line, which shows that the mod loaded.

Until then, the first form means your last working version is still running, though it unloads if the change still fails the next time Claude Code reloads all plugins. With the second form, run `/plugin` and see whether the `mods active` line names your mod.